**`oauth_scope` on `anthropic_federation_rule`**

`oauth_scope` is a required string argument of `anthropic_federation_rule`, the resource in the public beta Anthropic Terraform provider that mints OAuth access tokens for external OIDC identities. It takes OAuth scopes separated by spaces. OAuth callers may set only `workspace:developer` or `workspace:inference`. Other scopes, such as `org:admin`, require a Console session.

```terraform
oauth_scope = "workspace:developer"
```